Open-ended key-value containers are convenient in application code but don't translate well into a schema for Claude. Take a settings object modeled as strings mapped to strings: its schema names no keys, which leaves Claude with nothing specific to fill in. Maps, dictionaries, and record types all have this problem in Claude API structured outputs, the feature that makes responses follow a schema. The fix, when the fields are known in advance, is to declare each key of the object explicitly in the schema.